**How often should we be looking at our AI pilot numbers?**

Anthropic's Enterprise AI Transformation Guide, in its chapter "Step 1: Lay the foundation," advises two rhythms for a pilot's success metrics. Track them weekly, so that problems are caught early, and review them monthly, so that trends become visible. The metrics in question are the ones agreed before launch, which the guide says typically cover adoption, efficiency, quality and user satisfaction. When the numbers call for a change, the guide says to adjust your approach based on data rather than assumptions. It credits this routine with two effects: it creates accountability, and it builds confidence in the organization's AI initiatives.